Kenji's manager wants a one-line answer to the question "how good is the prompt right now?" Kenji, who builds an internal Q&A tool on the Claude API, has a separate score for every test question and no summary.

In a prompt evaluation workflow, a grader scores each of Claude's responses, typically from 1 to 10, and the average across all questions in the eval dataset (the set of sample inputs) is the objective measurement of the prompt. Claude Academy's example has three questions: a math question scored 10, an oatmeal question scored 4 and a Moon question scored 9. The calculation is (10 + 4 + 9) ÷ 3 = 7.66. Kenji can add up his own scores, divide by the number of questions, and report that figure as the baseline for the current prompt.